Do you have an `ant` CLI profile besides the one used for an `org:admin` sign-in to your Claude Console organization? The answer sets the cleanup once admin work is done. If yes, go back to the profile that was active beforehand. For one named `default`:

```bash
ant profile activate default
```

If no, the admin profile would remain the active one. Prevent that by revoking the tokens on the server and removing all profiles and credentials:

```bash
ant auth logout --all
```